**Who can run Claude Code in Anthropic's cloud**

For an Enterprise user, eligibility turns on the kind of seat held, and Anthropic names two: premium seats and Chat + Claude Code seats. Three other plans are listed as well, namely Pro, Max, and Team. Together these make up the availability list that Anthropic published in the Claude changelog for Claude Code cloud sessions, the feature previously known as Claude Code on the web.